**Knowing when to re-read an MCP resource**

A client that has read a resource from a Model Context Protocol (MCP) server may hold an outdated copy once that resource changes. To be told about such changes under the 2026-07-28 specification, the client opts in to the resource through the `resourceSubscriptions` field of its `subscriptions/listen` request. For opted-in resources only, the server can then report that the resource changed and might need another read. That server-to-client message uses the method `notifications/resources/updated` and the type `ResourceUpdatedNotification`.